Team and Enterprise members who lack billing access can ask their admins about usage credits from inside Claude Code. In a foreground terminal session, Claude Code can ask you to confirm (versions before v2.1.211 skipped this step) and then send the request. A second attempt while the first is pending only tells you a request has already been sent. An admin's dismissal clears the way for a new request, which was not the case before v2.1.222. The command you type for all this is `/usage-credits`.